**Correlating Claude Code events without exporting spans**

An application that runs Claude Code through the Agent SDK or `claude -p` can line up Claude Code's events with its own trace in a logging backend, with no traces exporter configured. The requirement is that the application sets `TRACEPARENT`, its W3C trace context, in the environment of the session. Inbound context applies to events as well as to beta trace spans, so every OTLP (OpenTelemetry Protocol) event log record then includes a `trace_id` and a `span_id`.